**Q: We have staging and production deployments of self-hosted Claude Managed Agents. Can they share one issuer and signing key for workload authorization grants? And will Keycloak do?**

Sharing is out: workload authorization grants (beta) need an issuer and signing key that no other deployment uses, so give each deployment its own. Keycloak, the open-source authorization server, is an option, but it needs extra setup. Otherwise, use an authorization server that fits the feature.

The remaining requirements are:

- Every server runs the latest release.
- Your API client points at your server.
- The MCP server uses the streamable HTTP transport.
- The MCP server's URL is `https` and contains neither a query nor a `%`.

A URL such as `https://mcp.example.com/tickets` has the right form.